**Briefing: GitHub's Copilot team at Code with Claude**

One session at Anthropic's Code with Claude event dealt with caching, harnesses and advisors when building on Claude at GitHub scale. Its subject was GitHub's Copilot team and the way that team runs Claude in a product used by a very large developer audience.

*Why GitHub was the case study.* Anthropic's page for the session says that the Copilot team ships Claude to millions of developers. It lists four places where those developers meet the model: chat, the CLI (command-line interface), the coding agent and code review. In Anthropic's description, the team has become one of the most demanding users of the Claude Platform.

*Who spoke.* The session had one speaker from each company. Mario Rodriguez, GitHub's CPO, appeared with Brad Abrams of Anthropic. Together they broke down how the Copilot team pursues two goals at scale: pushing quality up and pushing costs down.

*What the talk covered.* The techniques ranged from caching and evaluation to the Advisor strategy, which Anthropic's description of the session called new.

*What attendees were promised.* Anthropic presented the talk as useful beyond GitHub's own case. Its description ends with the line "Walk away with patterns you can apply to your own Claude-powered product." The session page also offers a recording to watch.